The Team Chat API and the Chatbot API are the two integration types that the Zoom plugin's Team Chat preflight runbook (anthropics/knowledge-work-plugins) asks developers to tell apart as its first check. The Team Chat API is the user type: it authenticates with user OAuth and calls `/v2/chat/users/...` endpoints. The Chatbot API is the bot type: it authenticates with client credentials and calls `/v2/im/chat/messages`. The runbook warns, "If this is wrong, everything else will fail."